On a Windows machine, PowerShell or Git Bash is the way to set up the script that fills the custom bar at the bottom of Claude Code. Users on macOS or Linux can write that script in Bash. In each case the feature being configured is the Claude Code status line, which runs your script and shows its printed output.